**We run finance reviews monthly. Can I cap and track team spend on Claude through Google Cloud?**

*We use Claude Models on Google Cloud (Anthropic managed), the Claude API run by Anthropic and reached through our Google Cloud project.*

Yes. Organization and workspace spend limits are set in the Claude Console, and you can manage workspaces either in the Console or through the Admin API. For reporting, there is the Usage and Cost Analytics API, which is in beta. The legacy Usage and Cost API is also available, but only its usage endpoint. The Rate Limits API lets code read your limits. If you need to attribute traffic to your own end customers, user profiles for end-customer attribution are supported as well.